A reseller runs several smaller Zoom accounts beneath his main one, and he would like a simple inventory of the clips that those accounts hold. His contractor asks which permission to add to the app and how much it allows.

The answer is `clips:read:master`. In the classic OAuth scopes reference of the partner-built Zoom plugin (anthropics/knowledge-work-plugins), which is drawn from Zoom's developer docs, it sits under the Zoom Clips heading with the description "view your subAccount clips info". An OAuth scope is a named permission, and the reference pairs scopes with the APIs associated with them. For `clips:read:master` there is exactly one: List all clips.

That suits an inventory. The contractor requests `clips:read:master` and builds the report on List all clips, since no other API is associated with the scope.